While a long simulation ran in the standalone Claude Science app, Farid liked to slip in quick questions without interrupting the job. In Claude, he typed `/btw` out of habit and looked for the same option.

That feature was the side chat, and side chats, including `/btw`, are not available yet in Claude Science in Claude. Ways to break in without stopping Claude's work are being explored, so for now he shouldn't count on asking something on the side mid-run. His old side chats also don't come over when he adds projects to Claude. If he still has access to the standalone app, he should copy any side chat text he wants to keep.